**Q: I answer ad-hoc data questions several times a week in Claude Cowork, always off the same analytics folder. Is there a better setup for someone doing this constantly?**

Create a Cowork project from that working folder. The working folder is the one holding your schema export or dbt models, metrics library and data dictionary, which Claude Cowork reads to write SQL against your real tables. Turning it into a project keeps your naming conventions and your certified-metric list attached. This is the recommended step for analysts who field ad-hoc questions regularly.